**Q: My environment check passed, so I figure the test run in the nextflow-development skill is optional and I can go straight to my real samples. True?**

No. In the `nextflow-development` skill of Anthropic's Bio-Research plugin, Step 3 runs the nf-core test profile, which validates the environment with small data, and it must pass before real data is run. The general form is:

```bash
nextflow run nf-core/<pipeline> -r <version> -profile test,docker --outdir test_output
```

For RNA-seq, with the version that the skill pins, the command becomes:

```bash
nextflow run nf-core/rnaseq -r 3.22.2 -profile test,docker --outdir test_rnaseq
```

The other two pipelines follow the same pattern: `sarek` with `-r 3.7.1` writing to `test_sarek`, and `atacseq` with `-r 2.1.2` writing to `test_atacseq`.